**The on-demand throughput error on Amazon Bedrock**

This HTTP 400 error from Amazon Bedrock means the request named a Claude model by its base model ID alone:

```text
Invocation of model ID anthropic.claude-opus-5 with on-demand throughput isn’t supported. Retry your request with the ID or ARN of an inference profile that contains this model.
```

Most AWS regions refuse an ID that has no routing prefix. Resend the request with an inference profile that includes the model, given either as an ID or as an ARN. For Claude Opus 5, `global.anthropic.claude-opus-5` is one such ID.